Cloud Run refuses a buildx OCI image index and needs images built for linux/amd64, and both constraints shape how a Claude apps gateway image is built for it. Start from the `linux-x64` glibc binary and tag the image for an Artifact Registry repository, where you push it afterward. The architecture constraint is met by `--platform=linux/amd64`, and the image index is avoided by `--provenance=false`:

```bash
gcloud artifacts repositories create claude-gateway \
  --repository-format=docker --location="$REGION"
gcloud auth configure-docker "${REGION}-docker.pkg.dev" --quiet

docker build --platform=linux/amd64 --provenance=false \
  -t "${REGION}-docker.pkg.dev/${PROJECT_ID}/claude-gateway/gateway:<version>" .
```